A salon-scheduling vendor buys Claude access through your platform. Its own team uses Claude for release notes, and its product passes Claude on to hair salons as a booking assistant. The vendor passed your eligibility check and asks for the extra safeguards "on everything."

Claude Platform's onboarding steps can't deliver that. When a customer serves Claude to their own customers, onboarding can give Enterprise Frontier Safeguards (EFS) only to that customer's internal use. The release-note work can be covered, and the salons' traffic can't be covered through these steps.

Since the vendor is eligible and wants EFS, have it tell you which requests are internal. Those go through a workspace with EFS on, and the salons' requests go through the workspace without EFS, under a separate user profile. To ask about EFS for the salons themselves, contact your Anthropic account team.